A flat-pack furniture company runs a Claude-powered assembly helper. Its developer scores every reply separately, and nearly all of them pass. Customers still end up with wobbly shelves. In one transcript the helper identified the wrong bookcase in its second reply, and the next six replies gave clear, tidy steps for that wrong product.

The scoring method hides this failure. When an eval (a set of inputs, a way to run the app, and a way to grade outputs) judges each assistant turn alone, a turn that follows from an earlier wrong turn can look fine and get marked "good", even though the conversation failed. For a multi-turn Claude app, make the conversation outcome the default target: here, whether the customer was guided through the right bookcase. Keep per-turn grading for cases where someone explicitly wants it.